Thinking block clearing removes older thinking blocks from a conversation's context. It is relevant on Claude Haiku 5.5, which retains thinking blocks from earlier turns and so accumulates extra input tokens. Claude Haiku 4.5 behaves differently and holds on to the latest turn's thinking only. Messages API code moving from Claude Haiku 4.5 should plan for the added input even when its requests don't set `thinking`.